The Claude API task-time equation, calls × time to first token + output tokens ÷ output speed + everything else, sets an order and does not deliver a verdict. Being first-order, it tells a developer which latency changes to look at first, while leaving open whether any of them works. A smaller model can finish later, and a prefetch can delay the first token. Effects like these become visible only in measurement.